Green pods on a dashboard are the only evidence a co-working company has that its second cluster can answer Claude's questions about room bookings. The first cluster goes dark tonight.

A Claude Enterprise MCP tunnel calls for a real test of a remaining install (a surviving copy of the tunnel stack) before the departing one is stopped. A member of the organization finds the connector in their connector settings in claude.ai and clicks **Connect** to sign in. The member then asks Claude to use one of the connector's tools, such as listing free rooms.

Repeat until the `mcp-proxy` log of a remaining install shows `request completed` with status `200` or `202`. A request can arrive at any connected install, so read the log using the remaining install's own cluster context, name, and directory. Skip the test only if calls already fail on every install.